Merchkit's Claude marketplace listing says that permissions for its product catalog plugin are scoped at the time the user connects. As a result, a user can grant read-only access to an agent that should only inspect the catalog. The listing makes two more claims about every Merchkit tool: each is workspace-scoped, and each runs the same validation as the Merchkit API.